A TypeScript Agent SDK hook can distinguish a startup from a resume, clear, compact or fork by checking `source` on the `SessionStart` event's input, whose values are `"startup"`, `"resume"`, `"clear"`, `"compact"` and `"fork"`. That input, `SessionStartHookInput`, may also report the strings `agent_type`, `model` and `session_title`, the numbers `seconds_since_last_response`, `context_tokens` and `estimated_cache_write_usd`, and the boolean `prompt_cache_likely_expired`. Any of those seven can be undefined.

```typescript
function onSessionStart(input: HookInput) {
  if (input.hook_event_name !== "SessionStart") return;
  if (input.source === "resume" && input.prompt_cache_likely_expired) {
    console.log(input.context_tokens, input.estimated_cache_write_usd);
  }
}
```